A computer science student downloads an Anthropic workshop project about company filings and finds that several key functions are unfinished placeholders. She wonders whether she has a broken copy. She does not: the Research Desk workshop in the anthropics/cwc-workshops repository is build-it-yourself.

Its `main` branch leaves five parts as numbered `TODO(workshop-N)` stubs:

- the chat round-trip (send a message, stream the reply)
- the agent definitions
- the memory mount
- the outcome kickoff
- the dispatch handler

The guided walkthrough, `WORKSHOP.md`, is divided into acts that walk her through filling these stubs in, so that she builds the Claude Managed Agents pieces herself. When she wants to compare her work or see a completed file, the finished versions of the stubbed files are in `solutions/`.